# Questions and answers: reviewing for the quizzes in the Vertex AI course

These answers concern the Claude Academy course "Claude with Google Cloud's Vertex AI".

**How many quizzes does the course contain?**
There are 9. Eight of them close the eight topic modules, one per module, and the last is the final assessment quiz.

**How much time is listed for the final assessment quiz, and what follows it?**
The listed time is 20 minutes. The completion badge is next in the course.

**Two modules begin with the word "Prompt". How do they differ?**
"Prompt evaluation" is about testing. It presents a typical eval (evaluation) workflow, then generating test datasets, running the eval, model-based grading and code-based grading. "Prompt engineering techniques" is about writing, with lessons on being clear and direct, being specific, structure with XML tags and providing examples.

**Where is the lesson on XML tags?**
"Structure with XML tags" is in "Prompt engineering techniques", between the lessons on being specific and providing examples.

**Prompt caching is in neither of those modules. Where is it taught?**
It belongs to "Features of Claude", which has three lessons on it: "Prompt caching", "Rules of prompt caching" and "Prompt caching in action".

**What else leads up to the quiz on features of Claude?**
Extended thinking, image support and citations are the other subjects of "Features of Claude", and their lessons come before the ones on prompt caching.